`configs` entries of the Claude Managed Agents toolset `agent_toolset_20260401` are modeled in typed SDKs as a union with eight members, one per built-in tool, discriminated by `type`. `BetaManagedAgentsBashToolConfigParams` is the member for `bash`. In Python, TypeScript and Ruby, this does not affect entries written as plain dicts or hashes containing just `name`, `enabled` and `permission_policy`; they are unchanged. A Python example:

```python
{"name": "bash", "enabled": True, "permission_policy": {"type": "always_ask"}}
```